**I keep getting surprised by the usage limit mid-task. Can Claude Code show me how much I have left before it cuts me off?**

It can, in a few ways. Before a usage window on your subscription plan runs out, Claude Code can warn you that most of it is gone, with a message such as:

```text
You've used 85% of your session limit · resets 3:45pm
```

To keep an eye on the remaining allowance as you work, add the `rate_limits` fields to a custom status line. If you work in the Claude Desktop app, click the usage ring instead. The `/usage` command also lists your plan limits and their reset times.